**Worked example: generating a Cost Basis Inventory report with tres-report-create**

A user of the TRES Finance plugin for Claude Code asks for a Cost Basis Inventory report. The plugin's tres-report-create skill triggers this export, `COST_BASIS_INVENTORY`, through the `transaction` GraphQL query rather than `organizationBalance`.

Suppose the trigger goes out with only the standard export parameters. The request returns 200, yet the report ends with `status: ERROR` and the message "must select exactly one asset class". The skill reads this pattern as a generator that needs an extra required filter. Its general remedy is to find the argument name with the `introspect` tool, fetch valid values from the matching list query (such as `assetClass` or `internalAccount`), add exactly what is required and trigger again.

Here the argument is `children_Asset_AssetClass_In`, and the ids come from this query, where `N` is the limit:

```graphql
query { assetClass(limit: N) { results { id name symbol } } }
```

One id goes into the filter variable of the trigger:

```graphql
query($exportFormat: String, $exportName: String, $currency: String,
      $outputFormat: ReportOutputFormat, $children_Asset_AssetClass_In: [String]) {
  transaction(exportFormat: $exportFormat, exportName: $exportName,
              currency: $currency, outputFormat: $outputFormat,
              children_Asset_AssetClass_In: $children_Asset_AssetClass_In) {
    results { id }
    totalCount
  }
}
```

Two or more ids would produce the same error as none. The trigger may also carry `children_BelongsTo_In: [String]`, with one value at most.

Before executing an assembled query like this one, Claude can run `validate_query`, which the skill recommends because it catches argument, type and selection mistakes without creating a junk report. The filter for this report is already documented, but the sequence mirrors the skill's advice for unfamiliar reports: start with just the export parameters and let the error messages reveal which filter to add.